A product developer adds web search to a research agent and connects an MCP server. The agent's sessions now sit idle, with nothing running their tools.

His team uses the openshell-policy reference from anthropics/claude-quickstarts, which holds each NVIDIA OpenShell sandbox to a signed ceiling on network access. MCP and web tools bypass the sandbox: Claude Managed Agents dials MCP servers itself, and web search and web fetch run on Anthropic's side. The ceiling governs neither, so they are not admitted by default. A session whose resolved agent has either kind gets no worker unless the profile, the definition for that kind of agent, accepts them by setting `outside_routes`.

The check, `admit`, looks when a work item arrives, so a session updated afterwards is caught at the next one. Accepting these tools does not bring their traffic under the ceiling.